The value `claude-in-slack` marks telemetry that came from a Claude Tag session. It appears in the `app.entrypoint` attribute of Claude Code's OpenTelemetry metrics and events, but that attribute is off by default. To separate Claude Tag activity from other Claude Code sessions in a monitoring backend, turn the attribute on by setting `OTEL_METRICS_INCLUDE_ENTRYPOINT` to `true`.